For a list of BYOC SIP trunks in Zoom Phone, the call is `GET /phone/sip_trunk/trunks` (`listBYOCSIPTrunk`), while SIP groups come from `GET /phone/sip_groups` (`listSipGroups`). Ported numbers are listed by `GET /phone/ported_numbers/orders` (`listPortedNumbers`), and adding an order ID, as in `GET /phone/ported_numbers/orders/{orderId}`, returns ported numbers details (`getPortedNumbersDetails`). The partner-built Zoom plugin in anthropics/knowledge-work-plugins files all four of these GET operations under the Settings tag of its Phone API reference.